**Reference: the 12 tools of the Intuit Mailchimp plugin**

The Claude marketplace lists Intuit Mailchimp as a plugin for building marketing campaigns, and its page names 12 tools. In the order shown there, they are:

1. campaign-planner
2. edit-campaign
3. save-to-mailchimp
4. get-email-themes
5. replace-image
6. edit-text
7. apply-theme
8. set-active-campaign
9. get-enrichment
10. get-campaign-content
11. generate-image
12. scrape-product-images

Every name is lowercase with words joined by hyphens, and the names share some vocabulary. Four contain "campaign": campaign-planner, edit-campaign, set-active-campaign and get-campaign-content. Three refer to images: replace-image, generate-image and scrape-product-images. Two refer to themes: get-email-themes and apply-theme. The remaining three are edit-text, get-enrichment and save-to-mailchimp.

Sorting by the first word gives a second pattern. Three names begin with "get" (get-email-themes, get-enrichment and get-campaign-content), and two begin with "edit" (edit-campaign and edit-text).

Only save-to-mailchimp has Mailchimp in its name. A Mailchimp account also appears in the plugin's description: a user who is ready to send a campaign connects an account or creates one, imports the assets, and reaches their audience that way.